Priyanka maintains a busy repository and would like Claude to post in Slack whenever anyone opens a new pull request there. She looks for the right phrasing and can't find one.

Claude Tag doesn't support that trigger. From Slack, you can't set up a routine (Claude's standing work in a channel) that fires on repository events such as every new pull request. The one way Claude Tag reacts to GitHub events is a subscription to a single pull request. Claude then wakes on activity on that pull request, such as a comment, a failed check, or a merge.

For a change she cares about, Priyanka names the pull request and its repository:

```text
@Claude subscribe to PR #482 in acme/data-pipeline. When CI finishes or a review lands, post here, and tag me if anything failed.
```